A clean `doctor` result doesn't clear a Claude Enterprise MCP tunnel client that won't connect. This diagnostic command passes even when the tunnel is at capacity, and it also passes when the log shows `exceeds limit 100`, so check for both. On Helm, a new pod that is `Running` but not Ready during a rollout similarly needs two checks: the tunnel client's connection and whether the tunnel is at capacity.